**What the memory tool supplies and what it leaves to you**

The Claude API memory tool comes with two things from the API side: the tool protocol, which defines the memory operations Claude can request, and an auto-injected system prompt that establishes the memory-checking behavior. Storage is not included. The developer has to implement the file backend that reads and writes the memory files when Claude's tool calls arrive.